Each change to a file in a Claude Managed Agents memory store leaves a snapshot behind. If a preferences file is written, later edited and finally removed, three immutable records result, marked `created`, `modified` and `deleted` in turn. They show the file's history for auditing, and they let a developer roll back to a given point or redact one. In this public beta feature the records are called memory versions, each belongs to its memory, and their IDs start with `memver_`.